Mei-Ling is the only engineer at a small logistics startup. She gives Claude sizeable jobs, then sits and watches the screen the whole time, because she does not feel safe walking away. The supervision eats the hours she hoped to save, and she has no method for deciding when the work can proceed without her.

Claude Academy addresses this in its "Build with Claude" collection, which teaches how to run long, hands-off sessions that can be trusted. Hands-off means that the person is not steering every step. Both halves of that description matter to Mei-Ling: she needs sessions that run long without her, and she needs grounds to rely on them. The collection covers Claude Code, the Claude API, and agents, and she can find it at https://academy.claude.com/collections/build-with-claude, where she should select the material on long sessions.